**Chunked legal summarization in Python with Claude Opus 5.6**

*What does chunk-then-merge look like in code?*

Anthropic's legal summarization example cuts text into 20,000-character chunks, calls `summarize_document()` (a one-request summarizer) on each, then merges them in one final call. This Python SDK version shortens the prompts:

```python
import anthropic

client = anthropic.Anthropic()


def chunk_text(text, chunk_size=20000):
    return [text[i : i + chunk_size] for i in range(0, len(text), chunk_size)]


def summarize_document(
    text, details_to_extract, model="claude-opus-5-6", max_tokens=16000
):
    details = "\n".join(details_to_extract)
    prompt = f"Summarize this sublease agreement. Focus on:\n{details}\n\n{text}"
    response = client.messages.create(
        model=model,
        max_tokens=max_tokens,
        messages=[{"role": "user", "content": prompt}],
    )
    return next(block.text for block in response.content if block.type == "text")


def summarize_long_document(
    text, details_to_extract, model="claude-opus-5-6", max_tokens=16000
):
    details = "\n".join(details_to_extract)
    chunk_summaries = [
        summarize_document(
            chunk, details_to_extract, model=model, max_tokens=max_tokens
        )
        for chunk in chunk_text(text)
    ]
    prompt = f"""Combine these summaries into a coherent overall summary:
<chunked_summaries>
{"".join(chunk_summaries)}
</chunked_summaries>
Focus on:
{details}"""
    response = client.messages.create(
        model=model,
        max_tokens=max_tokens,
        messages=[{"role": "user", "content": prompt}],
    )
    return next(block.text for block in response.content if block.type == "text")
```

The technique is called meta-summarization, and `chunk_size` counts characters.